**Why `#57` is not a link but `acme/mobile#57` is**

Dana, a QA engineer, triages bug reports with Claude Code. She notices that some issue numbers in Claude's replies can be clicked and others can't. "See #57" does nothing, while "see acme/mobile#57" opens the bug.

The form of the reference explains the gap. Claude Code's issue reference links cover exactly one pattern, the two-part `owner/repo#123`, in which an owner and a repository name come before the number. A number standing alone, such as `#123`, remains plain text.

When Dana wants a clickable triage list, she can ask Claude to write each issue with owner and repository included, outside code formatting. The links then work provided her terminal supports hyperlinks and her repository's git remote is on a host that Claude Code links for, such as github.com.